Customers at a bike shop's information kiosk ask quick spoken questions, and Hana, who maintains it, notices people drifting off while the assistant composes its answer. She needs replies that come fast but still read well.

For this, the Claude Cookbook's ElevenLabs voice assistant notebook picks `claude-haiku-5-5` and sets effort to low through `output_config`, describing the pair as giving fast, high-quality responses. With the Anthropic Python SDK, where `anthropic_client` is an `anthropic.Anthropic` client and `transcription.text` is the transcribed speech:

```python
message = anthropic_client.messages.create(
    model="claude-haiku-5-5",
    max_tokens=1000,
    output_config={"effort": "low"},
    messages=[{"role": "user", "content": transcription.text}],
)
```

In the notebook's sample run, `claude-haiku-5-5` answered "Hello, Claude." with this non-streaming call in 1.03 seconds. The notebook then switches to streaming with the same model and effort setting to shorten the perceived wait further.